A typo noticed in a prompt template just after submission is one reason to call off a Claude API Message Batch, which could otherwise take up to 24 hours to process. From Ruby, this needs the batch ID that was saved at creation time. Pass it to `client.messages.batches.cancel`, which sits on the same resource as `create` and `retrieve`.

```ruby
saved_id = File.read("batch_id.txt").strip # the stored batch.id
client.messages.batches.cancel(saved_id)
```